Writing prompts that are clear and direct, making them specific, organizing them with XML tags and supplying examples are four skills that each have a dedicated lesson on Claude Academy. A learner who wants to study these prompt-writing techniques will find them in the course "Claude with Amazon Bedrock", where they are grouped in the module called "Prompt engineering".